The four stability classes used when designing for Claude API prompt caching sort inputs by how often they change: never, per session, per turn, and per request. The rendered prompt should run in the same sequence, so that stable content is physically ahead of volatile content. The order matters because caching is a prefix match, in which a change invalidates all cached content that comes after it.